# `tool_result` blocks: one per `tool_use`

A `tool_result` block is the answer to a `tool_use` block, the content block in which Claude asks for a tool to be run. In the Rust client of the Model Context Protocol (MCP) "Build an MCP client" tutorial, docs version 2026-07-28, each requested tool is called through the MCP session and exactly one `tool_result` is built for each `tool_use`. The pairing holds for failed calls as well, since every `tool_use` needs a matching result.

```rust
let mut tool_results = Vec::new();
for tool_use in &tool_uses {
    // call the tool with session.call_tool(params),
    // then push one tool_result whose tool_use_id is this block's id
}
```